**Finding out why the totals differ, and how to fix them**

Lucía, a part-time bookkeeper for a bicycle shop, knows only that the bank's total and the books' total differ. She needs the reasons, and corrections she can check before anything is posted.

A bank reconciliation in Cowork, a workspace in Claude, returns both. Given the bank statement and the chart of accounts (the list of accounts in the shop's books), Claude's response shows three things:

- the reconciliation logic
- the specific discrepancies found, for example a bank fee that was never recorded, missing interest income, or a duplicate payment
- correctly formatted journal entries, the bookkeeping records that correct those discrepancies

The entries balance and use the IDs from the shop's own chart of accounts. They are delivered ready for review, so Lucía reads through them before entering them in the books.